An immunologist prefers working in notebooks, but her freshly built environment does not appear among the kernels she can choose. The environment reference in the scvi-tools skill of Anthropic's Bio-Research plugin has a Jupyter setup step for this. It installs ipykernel and then registers a kernel:

```bash
pip install ipykernel
python -m ipykernel install --user --name scvi-env --display-name "scvi-tools"
```

The command gives the kernel the name `scvi-env`, the same name that the reference uses for its Conda and pip-only environments, and the display name "scvi-tools". It also passes the `--user` flag.

She wants to plot results in the notebook as well. For interactive plots, the reference installs two more packages, matplotlib and seaborn:

```bash
pip install matplotlib seaborn
```